Under 6000 words is the length limit on the account of progress that the judge produces at every planning step of `/math-proof:siege` (math-proof plugin). The text is written anew rather than edited, and it takes the place of the prior version. Since subsequent rounds and the final assembly of the proof depend on it for the history of the attempt, the plan brief requires that all still-relevant material be carried over. This running summary is saved as `DIR/round{r}_summary.md` for round r.